Managed settings are the Claude Code settings that an organization deploys to its users. They most commonly arrive in one of three ways. Server-managed settings are fetched by Claude Code from the claude.ai admin console or from a self-hosted Claude apps gateway. MDM or OS-level policies and `managed-settings.json` files in a system directory form the second route. The third is an embedding host such as Claude Desktop, which supplies them through the SDK `managedSettings` option.